Supabase MCP, PostgreSQL MCP and Convex MCP are the three database servers covered by the quick-reference detection table of the claude-automation-recommender skill (claude-code-setup plugin, anthropics/claude-plugins-official). The table matches codebase signals to Model Context Protocol (MCP) servers. Supabase MCP is suggested by `@supabase/supabase-js`. PostgreSQL MCP is suggested by `pg` or `postgres`. Convex MCP has three alternative signals: `convex` in the dependencies, a `convex/` directory, or a `convex.json` file.